**Q: Failover question: if a Claude Mythos 5.2 call fails, we resend the same `messages` to an older model. Does the earlier reasoning carry over?**

It does not. Thinking blocks produced by Claude Mythos 5.2 can't be read by any model released before it, and the same holds for blocks from Claude Fable 5.2. When your failover request replays them to an earlier model, the Claude API drops those blocks on that request.

For prompt caching, a dropped block changes the messages cache from its position onward, and there is no workaround. Your failover also switches models, which is a separate cost: caches are model-scoped, so the tools, system and messages caches are all rebuilt for the older model.